**Server, database and workers under the customer's operation**

A server, the database behind it, and the workers on which agents use their shell and file tools: these are what a customer operates when it keeps Anthropic's whole agent service on its own cloud or on-premise. Under this arrangement the harness that calls Claude, the sandboxes that run agent code, the credentials and the session history all sit in the customer's environment. Anthropic calls it self-hosted Claude Managed Agents and released it as a private beta in November 2026.